**Google Cloud attribute conditions for Claude Tag agents**

The attribute condition on a Google Cloud workload identity provider decides which tokens from Claude Tag's federated agent access it accepts. This condition admits every agent in your organization:

```
assertion.sub.startsWith("wimse://identity.anthropic.com/org/<your organization ID>/agent/")
```

So does the following one, provided `attribute.org` is mapped from `assertion.tenant`:

```
attribute.org == "<your organization ID>"
```

A condition that enumerates full subjects has to include the requesting agent's subject. Check each full subject against your **Subject prefix**, the string inside `startsWith` above, before adding it.